**My user typed a question while a build was running in the background and Claude was busy calling other tools. I passed it straight along, but no reply showed up. What went wrong?**

The timing is the likely cause. With async tools on the Claude Messages API, Anthropic recommends a short instruction asking Claude to reply to the user, and that instruction is appended to your answer to a `wait` call (the call Claude makes when it has nothing to do until a result arrives). When Claude is calling other tools, no wait call exists to answer, so the instruction has nowhere to go, and the reply often fails to reach your application.

If the message isn't urgent, keep it in your application. Send it once Claude calls only `wait` or ends its turn.